# Comparison: MCP servers with and without in-chat UI

The build-mcp-server skill in Anthropic's mcp-server-dev plugin treats the need for an interface inside the chat as a factor in how a Model Context Protocol (MCP) server is deployed. An MCP app renders interactive widgets in chat. MCPB packages a local server with its runtime.

| Scenario | Deployment in the skill's decision matrix | Tool pattern |
|---|---|---|
| SaaS API needing rich forms or pickers | MCP app, remote | One tool per action |
| Local desktop app needing in-chat UI | MCP app, packaged as MCPB | One tool per action |
| Driving a local desktop app | MCPB | One tool per action |
| Reading or writing the local filesystem | MCPB | Depends on the size of the action surface |

Both desktop rows use MCPB and one tool per action, and the need for in-chat UI is what turns one of them into an MCP app. The two MCP app rows differ in where they run: remotely for the SaaS API, as MCPB for the desktop app. Among these four rows, only the filesystem case leaves the tool pattern open.

Widgets are not the only way to collect input. Elicitation is spec-native user input in the middle of a tool call, and `references/elicitation.md` covers it together with a capability check and a fallback. Two neighboring files cover other protocol features. `references/resources-and-prompts.md` describes the two non-tool primitives, and `references/server-capabilities.md` treats instructions, sampling, roots, logging, progress and cancellation.